**After we remove someone from a group through Anthropic's Admin API, we write the response's `group_id` to our logs. Is that response affected by the `2026-10-21` renames, or only the member records?**

It is affected too. In Claude API version `2026-10-21`, RBAC (role-based access control) group members stopped returning `group_id`, and so did the response to removing a member. Read `rbac_group_id` in both places.

While you're in that code, check how it handles the groups themselves. The same version dropped `roles` from RBAC groups, and `role_ids` is the field to use instead. In short, a group has `role_ids` where it had `roles`, and a member or a removal response has `rbac_group_id` where it had `group_id`.